**Egress from our cluster is default-deny. Is allowing TCP 443 enough for a Claude Platform MCP tunnel?**

No, the port is 7844, and it is used over both TCP and UDP. In an MCP tunnel (a research preview feature on Claude Platform), the connector container cloudflared dials out to the tunnel edge, which is a set of Cloudflare edge servers. Allow outbound traffic to these destinations:

| Item | Value |
| --- | --- |
| IPv4 range | `198.41.192.0/19` |
| IPv6 range | `2606:4700:a0::/44` |
| Port | 7844 |
| Protocols | TCP and UDP |

The rule is egress only. Your firewall sees outbound traffic on port 7844, and no inbound port is opened for the tunnel.